**Q: I'm a new paralegal and we've just installed Anthropic's IP Counsel plugin. There's a skill called `clearance` in it. What kinds of requests should make me reach for that one?**

Three situations fit the `clearance` skill in the `ip-legal` plugin of anthropics/claude-for-legal. The first is when someone proposes a new trademark. The second is when you're asked whether a mark is available, or asked to run a knockout search. The third is when you're assessing likelihood-of-confusion factors ahead of a full professional search. In all three cases the skill gives you a first-pass triage in the form of a flag list. It is not a clearance opinion, which still requires the full search and the judgment of registered trademark counsel.